**Total beginner question: when Claude is given GitHub repos for Slack, is it all-or-nothing access?**

No. A Claude Tag Bundle, which can give Claude access to GitHub repositories wherever you attach it in Slack, sorts its repositories into two lists. The write access list names the repositories that Claude may write to, and write access already includes reading. The read-only list names those that Claude may read but not write to. The two lists can't overlap.

A single Bundle can therefore mix access levels: put your app's repository on the write access list and your documentation repository on the read-only list. You can edit the lists in claude.ai or through the Claude Tag API, which is in beta and available to Claude Enterprise organizations only.